Who sets the premium for faster Claude Opus 5.6 output on Claude Models on Google Cloud (Google managed)? Google Cloud does, and the option is enabled there with a setting on a Messages API request:

```json
{ "speed": "fast" }
```

The same setting works on Claude Models on Google Cloud (Anthropic managed), also at premium pricing. The feature behind it is fast mode, which Anthropic brought to Claude Opus 5.6 on both offerings on December 21, 2026.